**How to confirm that a Claude model supports async tools**

Async tools are a Messages API feature in which a slow custom tool call gets a running result (a `tool_result` with `status: "running"`) at once and a late result (any later `tool_result` for that call) when the work is done. Check model support before building on it.

**Step 1: Look for the model among the supported ones.** Support begins with Claude Opus 4.8 and covers newer models:

| Family | Model IDs |
| --- | --- |
| Fable | `claude-fable-5-2`, `claude-fable-5-1`, `claude-fable-5` |
| Mythos | `claude-mythos-5-2`, `claude-mythos-5-1`, `claude-mythos-5` |
| Opus | `claude-opus-5-6`, `claude-opus-5-5`, `claude-opus-5`, `claude-opus-4-8` |
| Sonnet | `claude-sonnet-5-6`, `claude-sonnet-5-5`, `claude-sonnet-5` |
| Haiku | `claude-haiku-5-5` |

**Step 2: Ask the Models API about anything newer.** On the Claude API, code can read a model's `capabilities.async_tools.supported` value from the Models API before it sends a request. Use this for a model released after those in the table.

**Step 3: Know what an unsupported model does.** An older model rejects the request with a 400 error if it contains the wait tool (`{ "type": "wait_20261101", "name": "wait" }`), a running result, or a late result. Any one of the three is enough, so merely declaring the wait tool fails.

**Step 4: Check the organization as well.** A supported model isn't sufficient when the organization has HIPAA readiness enabled. Async tools are unavailable there, and the same three request elements produce a 400 error.